A retired homeowner wants to understand rooftop solar before talking to an installer. He types to Claude as he would speak: "I need to know about those things people put on their roofs that use sun - those solar panel things, I think they're called."

That exact sentence is the example of a vague request in the Claude Academy course "Claude with Amazon Bedrock." It circles the topic and never says what Claude should produce. The clear version is:

"Write three paragraphs about how solar panels work."

The rewrite follows the rules for a clear prompt to Claude. Its language is simple, it states exactly what is wanted, and it leads with the task. The homeowner has now named the subject (how solar panels work) and the amount of text (three paragraphs) in a single short line.